**`AnalyticsSkillOfficeMetrics` vs `AnalyticsSkillOfficeProductMetrics`: what's the difference?**

The difference is how many Office products each object covers. Both belong to the Claude API's organization Analytics endpoints, and both hold Office Agent activity metrics for a single skill on a given day.

`AnalyticsSkillOfficeMetrics` presents those metrics broken out by Office product. `AnalyticsSkillOfficeProductMetrics` holds them within one Office product only. The same naming pattern appears for users: `AnalyticsOfficeMetrics` gives a single user's Office Agent activity on a given day broken out by Office product, and `AnalyticsOfficeProductMetrics` gives it within one Office product.